**Q: My brief is one continuous 8-second shot, no cuts, and nothing comes after it. That's the kind of job Sora 2 is meant for in QuickDesign, right?**

Yes. According to the QuickDesign skill in the anthropics/claude-plugins-community repository, Sora 2 Image-to-Video (`sora2-i2v`) suits a single-shot brief of 4, 8 or 12 seconds that needs no multi-segment cuts. Eight seconds is one of those three durations.

The other condition is that voice continuity across segments is not required. Sora 2 does not accept `audio_urls`, so earlier audio cannot be passed in to keep a speaker sounding the same in a later clip. Since your shot stands alone with no follow-up segment, that limit does not affect it.